A logistics company's security team collects events from a dozen vendors, and every vendor names its fields differently. An engineer there has started pulling Security posture activities from Anthropic's Compliance API and wants them to sit in the same tables as everything else.

Anthropic publishes a mapping from Security posture activities to the Open Cybersecurity Schema Framework (OCSF), an open schema for security events. The mapping pairs each activity field with an OCSF attribute, such as `id` with `metadata.uid`.

The conversion is the engineer's job. It runs in the company's own pipeline at a specific point: after the activities are read from the Compliance API and before they are stored. The logistics pipeline therefore has three stages in order: read the activity, convert it to an OCSF event, and write the converted event to storage.